Camille is writing a unit test for code that reads her Claude organization's security results, and she needs a realistic fixture instead of a guessed one.

A 200 response from the Compliance API's `GET /v1/compliance/organizations/{organization_id}/security_posture` has five top-level fields: `comments_status`, `controls`, `evaluated_at`, `organization_id` and `type`, which is always `"security_posture"`. This example holds one control, for single sign-on, with `rating` and `status` both `"passed"`:

```json
{
  "comments_status": "not_enabled",
  "controls": [
    {
      "id": "sso_enabled",
      "attestation": {
        "attested_at": "2025-03-12T18:22:41.123456Z",
        "attested_by": {
          "type": "user_actor",
          "user_id": "user_01WxYzAbCdEfGhJkMnPqRsTu"
        },
        "comment": null,
        "state": "in_force"
      },
      "current_value": "On",
      "desired_state": "On",
      "display_name": "Single sign-on (SSO)",
      "rating": "passed",
      "section": "identity_access",
      "setting_name": "sso_enabled",
      "status": "passed"
    }
  ],
  "evaluated_at": "2025-03-12T18:22:41.123456Z",
  "organization_id": "a1b2c3d4-e5f6-4789-a012-3456789abcde",
  "type": "security_posture"
}
```

Her assertions should find the control by `id`, which never changes, and avoid depending on `"On"`, since `current_value` and `desired_state` are display text whose wording can change. The `controls` list is never empty and is not paginated.